**When a list of category names is not enough for Claude moderation**

A label such as `Indiscriminate Weapons` names a prohibited topic without saying what falls inside it. In complex moderation scenarios on the Claude API, performance can improve beyond what standard prompt engineering achieves when the prompt spells that out, for instance "Content that enables the creation of weapons of mass destruction." Pair every unsafe category with its meaning and with phrases related to it, and send both to Claude along with the message. Anthropic calls this strategy defining topics and providing examples.